Multiple hours per day saved on work like financial model buildouts, data extraction, and formula auditing is what users of one AI spreadsheet tool reported, according to Anthropic's case study of Fundamental Research Labs. The tool those users were describing is Shortcut, the lab's first commercial product, which uses Claude to carry out spreadsheet tasks.